**Troubleshooting: no thinking between tool calls on Microsoft Foundry (hosted on Azure)**

*Symptom.* An agent calls the Messages API on Microsoft Foundry (hosted on Azure), and Claude does no reasoning between one tool result and the next call. Reasoning at that point in the loop is called interleaved thinking.

*Check the model first.* Under Azure hosting the feature is available on Claude Haiku 5.5; Claude Sonnet 5, 5.5 and 5.6; and Claude Opus 4.8, 5 and 5.5. On these models it is on by default in the Messages API, as part of adaptive thinking.

*If the model is Claude Haiku 4.5.* This is the sole model with interleaved thinking in beta on Azure-hosted Foundry. It interleaves only if two conditions hold at once: the request uses extended thinking, which is deprecated, and it carries the beta header `interleaved-thinking-2025-05-14`. Look for whichever one is missing.

*If the model is Claude Opus 4.5.* The same header applies to this model on the Messages API, but Azure-hosted Foundry does not list Claude Opus 4.5 for interleaved thinking at all. The beta for it is listed on Microsoft Foundry (hosted on Anthropic).

*If the model is any other version.* Claude Opus 5.6, Claude Opus 4.7, Claude Opus 4.6, Claude Sonnet 4.6 and the Claude Fable and Claude Mythos models are listed for the feature on Anthropic-hosted Foundry and not on Azure-hosted Foundry. The beta header is not the remedy, since Claude Haiku 4.5 and Claude Opus 4.5 are the only models it is listed for. Switch to a model on the Azure-hosted list or use the Anthropic-hosted option.